**Which tools does the Rhizome AI plugin give Claude?**

The Rhizome AI listing in the Claude Marketplace shows ten tools. Seven have "conversation" in their names: `rhizome_conversation_message`, `rhizome_conversation_wait`, `rhizome_conversation_read`, `rhizome_conversation_list`, `rhizome_conversation_display`, `rhizome_conversation_stop` and `get_rhizome_conversation`. The remaining three are `rhizome_document_read`, `rhizome_search` and `rhizome_dataset_list`. Nine of the ten names begin with `rhizome_`, and `get_rhizome_conversation` is the one exception. Rhizome describes the product behind these tools as an "AI Regulatory Coworker" that answers from facts it can tie directly to more than 130 indexed health authority databases.